**`read_only_repo_ids_added`, `read_only_repo_ids_removed`, and `read_only_repo_ids_truncated`**

`read_only_repo_ids_added` holds the GitHub IDs of repositories that became read-only for a Claude Tag Bundle, and `read_only_repo_ids_removed` holds the IDs of those that stopped being read-only. `read_only_repo_ids_truncated` is `true` when a long list of read-only changes was cut. The three fields are part of each item in `github_access_changes`, which has one item per GitHub organization whose access changed, in the Activity Feed event `ccr_agent_proxy_profile_updated`. The Claude Tag API is a beta available to Claude Enterprise organizations only.